**`NO_PROXY` and proxy-only egress**

`NO_PROXY` normally lists hosts that the Claude apps gateway reaches directly, skipping the proxy named in `HTTPS_PROXY`. It conflicts with the gateway's proxy-only egress mode: any `NO_PROXY` entry at all keeps proxy-only egress off. In a deployment that turns proxy-only egress on, the way to reach a telemetry collector listed under `telemetry.forward_to` is to allow that collector in the proxy and add no `NO_PROXY` entry for it.